The two downloads of the learner workbook in Claude Academy's AI Fluency for pK-12 Train the Trainer course suit different uses. The HTML file is a fillable copy, which the trainer can send by email or post for the people they train. The PDF is the printable version of the same workbook.